**`access_via` values on `claude_code_security_scan_project_member_updated`**

`access_via` is an optional field on the Compliance API activity `claude_code_security_scan_project_member_updated` (`GET /v1/compliance/activities`). It shows how the actor was authorized to change someone's access to a Claude Code Security scan project:

- `"owner"`: the scan project's owner.
- `"member"`: an individually added member.
- `"organization_share"`: the project is shared with the actor's organization.
- `"organization_admin"`: an administrator of the organization's security scanning.
- `"organization_capability"`: one of the organization's all-projects capabilities, such as "Manage all projects", which apply to every project in their workspace.

A sixth value is `"unspecified"`.